# How to port a computer use agent to Claude Opus 5.5

These steps move an agent written for an older Claude model to `claude-opus-5-5` on the Claude API. Each one removes a cause of a 400.

1. **Swap the tool definition.** `computer_20251124` fails with `does not support tool types: computer_20251124` on Claude Opus 5.5 on the Claude API. The same error comes from Claude Opus 5.6 and Claude Sonnet 5.6, and from Claude Fable 5.2 and Claude Mythos 5.2 outside Amazon Bedrock. Use `{"type": "computer_toolset_20260801"}` with no `name`, no display size and no beta header.
2. **Update the agent loop** so that it handles member tool calls from the toolset.
3. **Stop forcing tool calls.** Claude Opus 5.5 refuses `tool_choice` types `any` and `tool`, as do Claude Opus 5.6, Claude Sonnet 5.6 and 5.5, Claude Fable 5.2 and 5.1, and Claude Mythos 5.2 and 5.1. Send `{"type": "auto"}` and name the tool in the prompt (`strict: true` yields schema-valid arguments), or use structured outputs.
4. **Delete `temperature`, `top_p` and `top_k`.**
5. **Replace `budget_tokens`** with `thinking: {type: "adaptive"}`.

Steps 4 and 5 apply to one shared list: Claude Opus 5.6, Claude Sonnet 5.6, Claude Opus 5.5, Claude Opus 5, Claude Fable 5/5.1/5.2, Claude Opus 4.8 and Claude Opus 4.7. If a branch of the code still targets an older model that accepts `budget_tokens`, keep the value below `max_tokens` there, or that request also gets a 400.

The affected JSON fields afterward:

```json
{
  "model": "claude-opus-5-5",
  "thinking": {"type": "adaptive"},
  "tool_choice": {"type": "auto"}
}
```